**`CLAUDE_CODE_YOU_SHOULD_KNOW_DEBUG`**

`CLAUDE_CODE_YOU_SHOULD_KNOW_DEBUG=1` lets you watch the checks made by Claude Code's "You should know" mod as they happen. Those checks are background requests in which a side agent rereads the conversation for something you might have missed. Set the variable in your shell before you start Claude Code:

```bash
export CLAUDE_CODE_YOU_SHOULD_KNOW_DEBUG=1
```

The mod is off by default and requires Claude Code v2.1.287 or later.